`AnthropicGoogleCloud`, the Anthropic Python SDK client for Claude Models on Google Cloud (Anthropic managed), authenticates with Google credentials only. It never reads three Anthropic environment variables: `ANTHROPIC_API_KEY`, `ANTHROPIC_AUTH_TOKEN`, and `ANTHROPIC_BASE_URL`. Whatever values those variables hold in the environment have no effect on how this client signs in or where it sends its requests.